An architecture studio built a chat prototype that reads uploaded building specifications and talks to its project tracker through an MCP server. Now the team wants a long-running agent to do the same work, and the developer fears rewriting both the upload handling and the tracker link.

That may be unnecessary. On Claude Models on Google Cloud (Anthropic managed), the Claude API run by Anthropic and reached through a Google Cloud project, some Messages API features also work with Claude Managed Agents. The Files API and the MCP connector are two of them, and they match the studio's uploads and tracker connection. The MCP connector is in beta on this offering.

The word "some" matters: the overlap isn't promised for every Messages API feature. For anything else that the prototype uses, the developer looks under Availability on that feature's page for the details.